# Worked Example: Reading a `PluginVersion` Response

An administrator at a Claude Enterprise organization uploads a version through Create Plugin Version in Claude's Plugins API. The manifest declares the version `"v1.2.0"`, and the request includes release notes. Part of the 200 response follows:

```json
{
  "id": "pluginver_01KaZmQpRsTuVwXyZ2b4c6d8",
  "created_at": "2026-03-14T09:26:53.589793Z",
  "description": "Reviews pull requests against your team's conventions.",
  "display_name": "Code Review Helper",
  "manifest_version": "1.2.0",
  "plugin_id": "plugin_01JyHfbRkZvD1gW7oTqXc3Ne",
  "reach": "contained",
  "release_notes": "Adds a review checklist for database migrations.",
  "type": "plugin_version"
}
```

`type` is always `plugin_version`. `id` names this version, `plugin_id` names its Plugin, and `created_at` is an RFC 3339 timestamp. `reach` tells how far the version reaches; its possible values are `contained`, `privileged`, `remote`, and null.

`manifest_version` shows `"1.2.0"` because one leading `v` or `V` is dropped for display. The remainder is returned only when it has 1 to 64 characters, begins with a digit, and contains nothing except ASCII letters, digits, `.`, `+`, and `-`. A manifest version of `"latest"` fails the digit rule and would have produced null.

`release_notes` repeats the text sent with the upload, which can run to 5,000 characters. The notes are stored with the version and shown in its version history in claude.ai. An upload without them gets null here.

Three fields are omitted from the excerpt. `components` lists what the version contains and is null when not enumerated, `content_scan` is null until the version has been scanned, and `created_by` identifies the uploader or is null when that was not recorded.